A museum archive's Claude assistant has one job, rebuilding the image catalog, that takes far longer than the rest. The developer would like that job to keep going while Claude handles quick lookups, and planned to add it to the tool runner already used from the Claude SDK. Async tools, which run slow work in the background, fit the goal, but the SDK's tool runner doesn't support them. The developer has to write a loop that calls the Messages API directly, with a model that supports async tools. That loop has four duties. It runs the slow tool in the background, it answers wait calls (Claude's calls to the `wait` tool), it sends late results when background work finishes, and it ends each call that it stops. Anthropic's async tool loop tutorial builds such a program in about 15 minutes.